`.appAttest` triggers a three-step exchange the first time an app uses Claude on a device through the beta Claude for Foundation Models Swift package. The app requests a challenge from Anthropic, attests the device with Apple's `DCAppAttestService`, and trades the verified attestation for an access token. All of it runs automatically inside the package, which also requests fresh tokens as old ones expire, leaving the developer no attestation code to write.